**Runbook for removing a project where `is_coordinated` is `true`**

*I'm new to the Compliance API on Claude Enterprise. What's the sequence for deleting one of these projects?*

That flag marks a project in the new projects experience, which holds remote sessions instead of chats. Deleting it takes three steps:

1. **Export** what you must keep from three places: the project's sessions, its attachments, and the chats of the project's owner.
2. **Call Delete project** with a Compliance Access Key that has the `delete:compliance_user_data` scope.
3. **Confirm** the delete. A 200 is confirmation; otherwise check with Get project details.

Deletes are permanent, so the export has to come first. Be aware that the session list can leave out some older sessions, and Delete project can still remove those.